**Four misconceptions about the Access Transparency transparency log**

The transparency log is a beta, tamper-evident record of Access Transparency events that Anthropic maintains for eligible customers who have Access Transparency enabled. These beliefs about it are mistaken.

**"The format is proprietary."** It is built on four public specifications. C2SP tlog-tiles and C2SP signed note define what travels over the wire, RFC 9162 defines the tree and proof algorithms, and RFC 8785 defines how leaf JSON is canonicalized.

**"Any JSON serializer will do for rebuilding a leaf."** A leaf is the entry that an event becomes in the log, and leaves use one particular scheme: the JSON Canonicalization Scheme of RFC 8785 (https://www.rfc-editor.org/rfc/rfc8785). A custom verifier applies that scheme when it rebuilds the entry for an event.

**"Anthropic offers no tooling, so checking the log means writing a verifier."** `axt-verify` is Anthropic's verifier for the log. It is open source, and its repository is https://github.com/anthropics/axt-verify. The release in use must be able to rebuild the newest leaf version that the log writes.

**"A company with child organizations has one combined log."** Each child has a separate log, a separate origin (the fixed string that identifies the log) and a separate saved checkpoint. A parent-organization key can read any enrolled child's log, but the verifications run child by child, each with its own state.

The log is provided for information only. It is not designed or certified to satisfy any security, privacy or regulatory requirement, and each organization determines whether it fits its own obligations.